**Checklist artifacts for long Claude Code tasks**

A Claude Code artifact is a live web page published from your session to claude.ai, and it updates in place as the session continues. You can ask Claude to keep one current during a long task, which lets anyone with the link follow progress without reading the terminal. The artifact stays private to you until you share it. Pro, Max, Ultra, Team, and Enterprise plans include artifacts.

```text
Turn this migration plan into a checklist artifact. Check items off as you complete them and add a note for anything you skip.
```